A customer-review analyzer on the Start tier runs out of token capacity on Claude Opus 5. The developer plans to switch everything to Claude Haiku 4.5, expecting a bigger per-minute token allowance. On the Claude API, that switch gives the same allowance.

Every Opus, Sonnet, and Haiku rate limit row has identical input tokens per minute (ITPM) and output tokens per minute (OTPM) at a given usage tier:

| Tier | ITPM | OTPM |
| --- | --- | --- |
| Start | 2,000,000 | 400,000 |
| Build | 5,000,000 | 1,000,000 |
| Scale | 10,000,000 | 2,000,000 |

These figures cover Claude Opus 5.6/5.5, Opus 5, Opus 4.x (4.8, 4.7, 4.6, 4.5), Sonnet 5.6/5.5, Sonnet 5, Sonnet 4.6, Haiku 5.5, and Haiku 4.5. A larger allowance per row comes with a higher tier, and prompt caching helps on input because cache reads don't count toward default ITPM limits.